The Incident Procedure requirement is one of the security requirements for the Specialized Access level of Anthropic's Cyber Verification Program (CVP). It obliges the Customer, meaning the organization that holds the access level, to maintain a documented procedure for suspected compromise or misuse of its grant. The procedure has to address suspected events, so it is not limited to confirmed ones. A government entity can satisfy this requirement with a FISMA Authority to Operate that has an annual independent Inspector General assessment against NIST SP 800-53, or with an equivalent national scheme.